**What the ClaudeForFoundationModels repository provides**

`anthropics/ClaudeForFoundationModels` on GitHub hosts Claude for Foundation Models, a Swift package that serves as Claude Platform's library for Apple Foundation Models. It supports authentication with App Attest, in which Apple's attestation service proves that an iOS or macOS installation is an unmodified build of a registered app. On first use, the package requests a challenge from Anthropic, attests the device with `DCAppAttestService`, and exchanges the result for an access token. App Attest needs physical hardware with a Secure Enclave and applies only to the Claude API at `api.anthropic.com`. The package is a beta that requires the OS 27 betas, and its APIs might change.